**Q: Quick sanity check before I type these in. For Zoom Phone, the scope to get one phone number is plural, `numbers`, even though update and delete use `number`?**

Yes, that is how they are listed in the Zoom plugin's `granular-scopes.md`, the OAuth reference in Anthropic's knowledge-work-plugins repository that pairs Zoom API endpoints with granular scopes. Getting a phone number uses `phone:read:numbers`, with the plural. Updating a phone number uses `phone:update:number`, and deleting unassigned phone numbers uses `phone:delete:number`, both singular. Listing phone numbers has a separate resource name, `phone:read:list_numbers`. All four take an `:admin` or `:master` suffix, as in `phone:read:numbers:admin` or `phone:read:list_numbers:master`.